**Comparison: what carried over to the latest version of Claude Security**

When Anthropic retired the earlier version of Claude Security (Claude changelog, November 23, 2026), most Claude Enterprise projects had moved automatically to the latest version. Different parts of a setup were treated differently in that move.

| Item | Result in the latest version |
|---|---|
| Findings | Copied, each with its status |
| Scan history | Not copied |
| Schedules | Not copied |
| Organization-wide webhooks | Not copied; an organization owner creates them again on the Webhooks page |
| API IDs of moved projects and findings | Replaced with new IDs |
| Moved projects that were private | Visible to members with "View all projects" |

The items fall into three groups.

The first group is what was kept. Findings arrived with their status intact, so the state of each finding did not have to be rebuilt.

The second is what was left behind. Neither the history of past scans nor the schedules came across. Organization-wide webhooks were also omitted, and restoring them falls to an organization owner.

The third is what arrived in altered form. A moved finding keeps its status but is identified by a new ID in the API, and the same change of ID applies to the project that holds it. A moved project that used to be private can now be seen by any member who has the "View all projects" permission.